**Charts and diagrams in Claude Docs**

Charts and diagrams in Claude Docs are visuals that Claude builds inside a doc, pulling data from the apps you've connected. They don't update automatically. That holds even when the data comes from a connected app like Salesforce or Google Sheets. To refresh one, ask Claude to pull the latest data from your connected apps. The lack of automatic updates is a current limitation of Claude Docs.